"Add an example to match" and "Ask for options" are two practices for getting a better draft from Claude Cowork. The first means dropping an example you like into the working folder, the folder Claude has access to, so Claude matches its structure and voice. The second means adding "draft three versions with different angles" to the prompt, then picking the version that works best or mixing the best lines.